**Q: I'm new to Zoom development. Is there sample code anywhere for checking a user's camera and mic, and how does it get set up?**

Yes. Anthropic's knowledge-work-plugins repository on GitHub contains a partner-built Zoom plugin, a Claude plugin for planning, building and debugging Zoom integrations. Its probe-sdk skill includes a JavaScript example called "Diagnostic Page Pattern", which runs device checks with the Zoom Probe SDK.

Setup takes two lines. The example imports the `Prober` class from the `@zoom/probesdk` package and creates a single instance:

```javascript
import { Prober } from "@zoom/probesdk";

const prober = new Prober();
```

That one `prober` object is then shared by both exported functions, `runDeviceChecks(videoCanvas)` for the checks and `cleanupStream(stream)` for releasing media afterward.